Third-party cookies are a platform prerequisite of the Zoom Cobrowse SDK, according to the zoom-cobrowse-sdk skill in the partner-built Zoom plugin. They must be enabled for refresh reconnection, the behavior by which a co-browsing session recovers after a page refresh. The skill adds a related warning that a browser's privacy mode may limit certain features of the SDK.